The supported model list for fallback credit, the Claude Platform beta (header `fallback-credit-2026-07-01`) for retrying a refused request without paying twice to cache it, has ten entries in four families. Fable has three: `claude-fable-5-2`, `claude-fable-5-1` and `claude-fable-5`. Mythos has two: `claude-mythos-5-2` and `claude-mythos-5-1`. Opus has three: `claude-opus-5-6`, `claude-opus-5-5` and `claude-opus-5`. Sonnet has two: `claude-sonnet-5-6` and `claude-sonnet-5-5`.